**`DefaultHttpxClient` with `proxy` and `transport` in SDK 1.x**

`DefaultHttpxClient`, exported by the `anthropic` Python SDK, takes a `proxy` URL and a `transport`, and it is handed to `Anthropic` through `http_client=`. Combined with a `Timeout` object, it gives this 1.x configuration:

```python
import httpx2 as httpx
from anthropic import Anthropic, DefaultHttpxClient

client = Anthropic(
    timeout=httpx.Timeout(60.0, connect=5.0),
    http_client=DefaultHttpxClient(proxy="http://proxy.example", transport=httpx.HTTPTransport(retries=1)),
)
```

On 0.x the first line read `import httpx`, and every other line was identical. The alias makes `Timeout` and `HTTPTransport` come from `httpx2`, the fork of `httpx` that 1.x requires.